A bookkeeper serving local firms expected that her line of work would favor certain trades. Her best and worst clients, it turns out, are spread evenly across restaurants, shops and contractors. Should the description of her target client mention a trade anyway, so it looks complete?

The lead-finder skill in Anthropic's Small Business plugin says no. In its method for an Ideal Customer Profile, a description of the best customers built by comparing the top 25% and bottom 25% by value, a dimension belongs only if the two quartiles genuinely differ on it. When both are evenly spread across industries, the skill tells Claude to say that industry is not part of the profile instead of including it for completeness. The skill's guide warns that including dimensions where top and bottom look the same makes the profile look thorough and makes the search worse.